An analyst named Wei has moved from the search project to the recommendations project at an online retailer. His former lead, Farah, wants him off the search project's area in the Claude Console while he stays in the company's organization.

Farah needs to remove him from one Workspace, the kind of space that separates API resources by use case. On the Members page at platform.claude.com/settings/members, she first selects the search Workspace in the Workspace dropdown menu. At the end of Wei's row she opens "More actions" (three dots), selects "Remove member," and clicks "Remove" to confirm.

The dropdown deserves a check before confirming. If it shows "All," removing Wei takes him out of the whole organization instead. Members with organization Admin or Billing roles cannot be removed from Workspaces at all.